# Code Review: A Deploy Command That Needs a Script

**The change.** A teammate's pull request edits `.claude/commands/deploy.md`, a Claude Code custom command, and wants to ship a helper script alongside it.

**Comment 1: the existing file still works, but Claude can now run it.** Custom commands have been merged into skills in Claude Code. Files in `.claude/commands/` keep working, and Claude can invoke them without anyone typing the command. If we want deployment to start only when a person asks for it, the command file's frontmatter needs this line:

```yaml
---
disable-model-invocation: true
---
```

**Comment 2: the script means that this command should become a skill.** The way to add supporting files such as scripts is to convert the command. Move the file into a folder of its own and rename it:

```bash
mkdir -p .claude/skills/deploy
mv .claude/commands/deploy.md .claude/skills/deploy/SKILL.md
```

Nobody has to relearn anything, because the folder name becomes the command. The team still types `/deploy`.

**Comment 3: what we have after the move.** A skill is a `SKILL.md` file of instructions that Claude adds to its toolkit. By default Claude uses a skill when it is relevant, and a user can also invoke it directly as `/skill-name`.

**Comment 4: portability.** Claude Code skills follow the Agent Skills open standard, published at agentskills.io, which works across multiple AI tools. Claude Code extends that standard with extra features, among them invocation control, subagent execution and dynamic context injection. If anyone plans to use this skill in another tool, check which frontmatter fields belong to the standard and which are Claude Code extensions.